The Business Description of the S&P Global tear-sheet skill's Equity Research Tear Sheet changes with how well known the company is. For well-known, widely covered companies, the skill tells Claude to assume the analyst already knows the basic business and to lead with what is changing, such as strategic pivots, portfolio reshaping and new growth vectors, rather than a Wikipedia-style overview. For lesser-known companies, a brief "what they do" sentence is appropriate before moving to the dynamics that matter to the thesis.